Before a job interview at KPMG, a recent graduate wants to describe how the firm's use of AI has changed over time and where it is heading. KPMG US Vice Chair Todd Lohr laid out three phases in his November 2026 interview with Anthropic. Ten years earlier, he said, KPMG focused on predictive analytics, machine learning, and very bespoke applications of LLMs (large language models) for clients. The last three years were marked by bringing general intelligence to both clients and the KPMG workforce. At the time of the interview, Lohr said, the firm was at "another pivot point": its strategy was to embed its industry and domain knowledge, such as tax and legal, into AI platforms and products, working with partners like Anthropic.